Grace inherits the administration of a nonprofit's Claude Enterprise organization. Her predecessor said yes to a connector that she disagrees with, so she tries to refuse it through the Claude API and gets HTTP `400`.

The error code is `connector_request_approved`. The Deny Connector Request endpoint, `POST /v1/organizations/connector_requests/{directory_connector_id}/deny`, returns it when the Connector Request, the object that gathers members' requests for one directory connector, is already `approved` and no member is waiting on it. Such a request cannot be denied. If Grace's aim is that members cannot ask for the connector again, she sets a Connector Request Block on it instead.

The endpoint belongs to the Connectors API, a beta that requires `anthropic-beta: ce-connectors-2026-09-16`. It is for Claude Enterprise organizations only and is unavailable to Claude Platform (Claude Console) organizations and organizations with HIPAA readiness enabled.